**Where Managed Agents memory stores run, and which beta header each platform expects**

A session in Claude Managed Agents begins with a fresh context by default, and whatever state the agent accumulated disappears when the session ends. A memory store is the resource that lets an agent carry information such as user preferences or project conventions from one session to the next. On every supported model, this feature has beta status.

Four platforms offer memory stores, each through the Managed Agents API and each in beta: the Claude API, Amazon Bedrock, Claude Platform on AWS, and Claude Models on Google Cloud (Anthropic managed).

Memory store requests carry a beta header. Beta headers are how Claude Platform opens up experimental features and new model capabilities ahead of their inclusion in the standard API. The header required for memory store requests depends on the platform:

| Platform | Header for memory store requests |
| --- | --- |
| Claude API | `agent-memory-2026-07-22` |
| Claude Platform on AWS | `agent-memory-2026-07-22` |
| Claude Models on Google Cloud (Anthropic managed) | `agent-memory-2026-07-22` |
| Amazon Bedrock | `managed-agents-2026-04-01` |

Three of the four platforms share the dedicated memory header. Amazon Bedrock is the exception: its memory store requests use `managed-agents-2026-04-01`, and `agent-memory-2026-07-22` should not be sent there. The two AWS-related offerings are easy to confuse, but Claude Platform on AWS follows the Claude API's header rule, while Amazon Bedrock has its own.